**We're evaluating Google Cloud (Anthropic managed) for Claude Code. What works and what doesn't?**

This is the offering where you set `CLAUDE_CODE_USE_ANTHROPIC_GOOGLE_CLOUD` and reach the Anthropic-operated Claude API through your Google Cloud project.

Fast mode works on Opus 5.5 and later and on Fable 5.2. The Advisor works in Claude Code v2.1.300 or later, which sets this offering apart from Google Cloud (Google managed), though the Advisor is deprecated and turns off starting in January 2027.

You go without Channels, GitHub Actions, the analytics dashboard, server-managed settings, and the `/design-sync` and `/import` commands. Features that require a Claude subscription, such as cloud sessions and Remote Control, are unavailable as well, with Desktop partly supported via Claude Desktop on 3P.